Setting `display` to `"summarized"` within the `thinking` parameter of a Claude API request switches on streamed thinking summaries. The response stream then carries a summary of Claude's thinking first and the answer after it, so the people using an application can follow how the answer was reached. Claude may still skip thinking on a given request. With the Anthropic Python SDK, the setting is passed like this:

```python
thinking={"type": "adaptive", "display": "summarized"}
```